Product managers at a fitness app company collect user interview notes and ask Claude, via the Claude API, why people cancel. The analyses read well, but nobody can tell which conclusions came from the interviews.

A two-step quote-grounding prompt fits here. Step one pulls exact quotes, with a set phrase for when none exist. Step two builds the analysis only on those quotes and refers to them by number.

```text
<interviews>
{{INTERVIEWS}}
</interviews>

1. Extract exact quotes from the interviews that are most relevant to cancellations. If you can't find relevant quotes, state "No relevant quotes found."

2. Use the quotes to analyze why users cancel, referencing the quotes by number. Only base your analysis on the extracted quotes.
```

Extracting quotes first is recommended for long documents of more than 20k tokens, because it anchors Claude's response in the real text and reduces hallucinations (incorrect or context-inconsistent statements). It does not remove them completely, so critical conclusions need validation.